**Two versions per family, mostly, on Bedrock**

Someone choosing a model for code-triggered conversation summaries in Amazon Bedrock gets two Sonnet options (Claude Sonnet 5 and 5.5), two Fable options (Claude Fable 5 and 5.1) and two Mythos options (Claude Mythos 5 and 5.1). Opus offers four, namely Claude Opus 4.7, 4.8, 5 and 5.5, while Claude Haiku 5.5 stands alone in its family. This set is what Amazon Bedrock's Messages API lists for on-demand compaction, a beta feature identified by `compact-2026-09-04`.